A user who has run an eval across many models and settings wants to know which configuration to choose. One or two sentences, in place of a table, is the form that the eval-audit-and-sweep skill from Anthropic's "Picking the Right Model" workshop prescribes for that answer. Its illustrative wording names a model, an effort level and a thinking setting (`claude-sonnet-4-6`, `effort=medium`, thinking off). It then compares pass rate, cost per success and latency with a bigger model, Opus, and states the condition under which Opus would still be worth choosing.